The slack-gif-creator skill from Anthropic lists five ways to shrink a Slack GIF, and it tells Claude to implement a few of them only when asked to make the file smaller. The methods are fewer frames (10 FPS instead of 20, or a shorter duration), fewer colors (`num_colors=48` instead of 128), smaller dimensions (128x128 instead of 480x480), duplicate removal with `remove_duplicates=True` in `save()`, and emoji mode, in which `optimize_for_emoji=True` auto-optimizes.